For months, a contract-drafting tool on Claude Opus 4.6 has trimmed long negotiations by dropping the oldest messages, and lawyers notice that early agreed terms vanish. The tool runs on Claude Models on Google Cloud (Anthropic managed). Its maintainer suspects that a proper fix requires a newer model.

No upgrade is required. On-demand compaction, in beta through the Messages API, has Claude summarize the conversation when the application chooses. On both Google Cloud offerings (Anthropic managed and Google managed) and on Microsoft Foundry (hosted on Anthropic), it covers six Opus models: Claude Opus 5.6, 5.5, 5, 4.8, 4.7 and 4.6.

The tool sends the conversation with the `compact-2026-09-04` beta header and this parameter:

```json
"compaction": {"type": "summarize"}
```

The returned `compaction` block goes first in `messages`, unchanged, replacing the summarized turns. Documents inside those turns are gone afterward, so any contract still needed must be re-uploaded or restated.